Two routes lead to Claude Fable 5.2 for a team whose Claude Opus 5.5 traffic keeps no data under a legacy arrangement: switch on 30-day retention for a workspace, or get in touch with the Anthropic account team. One of them has to come before any traffic moves, since all Claude API calls to the model otherwise fail with a 400 `invalid_request_error`. Claude Fable 5.2 needs data retained for 30 days, and only Anthropic's express authorization makes it available under legacy zero data retention, known as Legacy ZDR.